Some Model Context Protocol (MCP) clients open with an `initialize` handshake (legacy, `2025-11-25` and earlier), and others send per-request metadata (modern, `2026-07-28` and later). A server author who wants to reach both groups is allowed, though not required, to implement the two behaviors in one server; revision `2026-07-28` phrases this as a MAY. The term for an implementation that covers both kinds of version is dual-era.